**Style compliance without scripts in Agent Skills**

Suppose an Agent Skill on Claude Platform produces prose, and no program exists to test it. Review can still be enforced. The Skill has Claude draft according to a written guide, then go through a checklist: consistent terminology, examples in the standard format, every required section present. For each problem, Claude notes the specific section involved, revises, and goes through the checklist again. The document is finalized and saved only once every requirement is met. This is the validation loop pattern with a reference document, such as `STYLE_GUIDE.md`, serving as the "validator," and the check consists of Claude reading and comparing.